**Stop re-explaining the same rules each close**

Marta runs finance operations for a chain of fitness studios. Each month she compares staff lists with payroll, and each month she retypes the same notes for Claude: which department codes correspond to which, and how to tell a full-time employee from a contractor. Last month she forgot one note and had to redo the work.

A project in Claude Cowork removes that repetition. After gathering her headcount files in one folder and giving Claude access to it in the Claude desktop app, Marta creates a project from that folder. The cost-center map and the FTE-vs-contractor rules (FTE means full-time equivalent) then stay attached every month, so April's headcount reconciliation starts with the same reference material that March's used.